When a data pipeline breaks and no one knows why, Claude can be put in the role of investigator to analyze the failure. Remediation can then be orchestrated through Claude on a class-wide basis, covering the category of problem beyond the one incident. Anthropic teaches both the investigation and the class-wide remediation in its on-demand webinar titled "Claude Code for Data Engineering".